Three to five years of a public company's statements, with every line item extracted, need a home before projections begin. They go into sheets named "Historical Income Statement", "Historical Cash Flow" and "Historical Balance Sheet", followed by a fourth sheet, "Historical Metrics", and a fifth, "Notes". The initiating-coverage skill in anthropics/financial-services has Claude build this five-sheet workbook in Step 1 of Task 2 and name it `[Company]_Historical_Financials_[Date].xlsx`.